**Q: What triggers a temporary ban in anthropics/claude-code-playground, and what does it block?**

Under the repository's Code of Conduct, a Temporary Ban is level 3 of four enforcement levels. It applies to a serious violation of community standards, including sustained inappropriate behavior. For a specified period of time, the person is banned from any sort of interaction or public communication with the community. During that period, no public or private interaction with the people involved is allowed, and this includes unsolicited interaction with those enforcing the Code of Conduct. Someone who violates these terms may go on to receive a permanent ban.